The pair of fields `evaluated_permission` and `evaluation` describes the permission check on a Claude Managed Agents tool-use event, which is the event that records an agent's tool call. The first field holds the result: `"allow"`, `"ask"` or `"deny"`. The second is an object whose `type` names the permission policy that produced the result. Most events include `evaluation`, but some do not.

```json
{
  "evaluated_permission": "ask",
  "evaluation": { "type": "always_ask" }
}
```

This excerpt shows a call paused for approval because its resolved policy is `always_ask`.